**Which 403s should I handle when removing a Slack channel from Claude Tag?**

The beta Claude API endpoint `DELETE /v1/organizations/claude_tag/slack_channels/{id}` has four error codes that come with HTTP status 403:

- `api_key_scope_missing`
- `claude_tag_writes_not_enabled`
- `compliance_configuration_restricted`
- `organization_level_scoped_api_key_required`

Each one arrives as the value of `error.details.error_code` in the response body. Because all four share the same status, read that field to tell them apart instead of branching on the status alone. Keep a fallback branch too, since this endpoint, like any other method, can also return the Claude API's general HTTP errors.